Priya administers her company's Claude Enterprise organization. A project team was dissolved last month, and the group that held its members still appears in the organization. She wants her cleanup script to remove it.

The Claude API has an endpoint for this job, Delete RBAC Group. Her script sends an HTTP DELETE request with the group's ID at the end of the path:

```
DELETE /v1/organizations/rbac_groups/{rbac_group_id}
```

Two conditions decide whether the call suits her case. First, the endpoint belongs to the RBAC Groups API, which only Claude Enterprise organizations can use, and Priya's organization is one. Second, a group that an identity provider provisioned (source type `"scim"`) cannot be deleted through the API while a directory is connected, so she checks where this group came from before she adds it to the script.